**I've allowed `Bash` outright. Does that mean something like `rm -rf ~` just runs?**

Your allow rule won't approve it. The Claude Agent SDK gives special treatment to `rm` and `rmdir` commands whose target Claude Code recognizes as a critical path, and `rm -rf ~` is an example. No allow rule covers these recognized removals, whether it's in `allowedTools` (TypeScript) or `allowed_tools` (Python).

The outcome depends on the permission mode: some modes ask about the removal and others deny it. If a removal does arrive at your `canUseTool` callback, the decision is yours, and the callback must allow or deny each one.